Having learned that server-delivered policy takes over at login, a desktop engineer asks whether the settings file on each device still does anything afterward. Her file points Claude Code at a certificate bundle for the agency's TLS inspection.

It still matters. With Claude for Government (early access for Claude Code), the organization's settings replace the device's Claude Code policy after a gateway sign-in, but the command-line tool keeps reading three things from the device's managed settings: the sign-in keys `forceLoginMethod` and `forceLoginGatewayUrl`, any `env` variables that the organization's settings leave unset, and the keys Claude Code reads from every admin source.

```json
{
  "forceLoginMethod": "gateway",
  "forceLoginGatewayUrl": "https://<claude-for-government-host>/gateway-api",
  "env": {
    "NODE_EXTRA_CA_CERTS": "<path-to-bundle>"
  }
}
```

In this excerpt of `managed-settings.json`, both sign-in keys are still read. `NODE_EXTRA_CA_CERTS`, which names her bundle, is read as long as the organization's settings leave it unset.